**Q: If I add `WITH SECURITY_ENFORCED` to a Salesforce SOQL query, it errors out when the user can't see a field I referenced, correct? Also, what do `USING SCOPE` and `FOR UPDATE` offer?**

Correct. `WITH SECURITY_ENFORCED` enforces field-level and object-level security, and it throws an error if the user cannot see a referenced field.

`USING SCOPE` takes a filter scope, one of `everything`, `mine`, `mine_and_my_groups`, `my_territory`, `team` or `delegated`.

```
SELECT Id, Name FROM Account USING SCOPE mine WITH SECURITY_ENFORCED
```

`FOR UPDATE` locks the returned rows for the transaction. The Salesforce API reference in the salesforce plugin of Anthropic's claude-tag-plugins repository describes it as rarely useful over REST.